Highly technical content goes out of date quickly when a new policy is released, and at Cyera the sales team would tell the privacy and GRC (governance, risk and compliance) analyst that an older post had become incorrect. A cleanup he did perhaps monthly now happens automatically each week, Joe Tustin said. Each new post triggers a scan of all earlier material in the domain, and outdated items become tickets assigned to the analyst. His Claude agent does this work.